Midway through a long debugging conversation, an incident-analysis assistant has one request declined and hands the conversation to a second Claude model. The developer had expected the new model to carry on from everything the first one had reasoned through, but cannot count on that.

This handoff is fallback on the Claude API. It follows a refusal, the HTTP 200 response with `stop_reason` set to `refusal` that a safety classifier produces. Fallback sends the same request to another model, which has its own safeguards and can usually answer. The first model's thinking, meaning its earlier reasoning, is usually unreadable to the fallback model. The developer should design the retry on the assumption that this reasoning does not carry over. The answer then comes from the fallback model, which might also be less capable than the first.